Claude Fable 5, acting as the model that hands work to subagents, is significantly more dependable than Claude Opus 4.8 at dispatching them in parallel and sustaining them. A subagent is an agent that receives a delegated piece of the task. Claude Fable 5 also reliably manages ongoing communication, both with long-running subagents and with peer agents.